**When a memory operation fails, should my handler throw? What does the Cookbook sample do if the text to replace shows up twice?**

The Claude Cookbook's sample Python handler for the Claude API's `memory_20250818` tool returns errors as strings instead of raising them. For `str_replace`, it refuses to edit when `old_str` is missing from the file, and also when it appears more than once, in which case it asks for a more specific string:

```python
if old_str not in content:
    return f"Error: old_str not found in {path}"
if content.count(old_str) > 1:
    return f"Error: old_str appears {content.count(old_str)} times; be more specific."
```

An unrecognized command produces `Error: unknown command '...'`, and any exception is caught in the `handle` method and returned as an `Error: ...` string as well.